Priya builds an internal finance bot on the Claude API and can't see why a short answer arrives with a huge input token count. Her tools return long vendor records that she cannot modify.

The Claude Cookbook guide on Programmatic Tool Calling (PTC), published November 24, 2025, measured the same effect. Its baseline agent used regular tool calling on `claude-sonnet-4-6`, and the final response alone took 52,533 input tokens and 992 output tokens, 53,525 in total. The raw expense records returned by the tools had all passed into the model's context window.

PTC fits her case: Claude writes code that calls tools inside the Code Execution environment and strips irrelevant data before it reaches the context. Priya adds the `allowed_callers` field to each tool that code should be able to call; tools without it default to model-only invocation. The guide requires Python 3.11+ and Anthropic Python SDK 0.72 or later.